The seven-role setup file from the Claude Console's **Connect storage** dialog is the only file to run for a new Amazon S3 bucket in Enterprise Frontier Safeguards (beta) customer-owned storage. It creates seven IAM roles, which give Anthropic access to the bucket. Its header may name a different AWS region from the one you typed into the dialog. In that case the dialog's region is the one to follow, so create all of the resources there.